To get a repeated preamble reused across requests, the developer of a pet-store chatbot once padded its 600-token store policy with filler text until it passed 1,024 tokens. The bot is now leaving Claude Sonnet 5 for Claude Opus 5.6.

The padding was a workaround for prompt caching's minimum cacheable prompt, the shortest prompt that can be cached. On Claude Sonnet 5 that minimum is 1,024 tokens. On Claude Opus 5.6 it is 512, so the original 600-token policy is long enough and the filler can go.

The minimum also drops to 512 tokens for code arriving from Claude Opus 4.8, 4.7, 4.6, 4.5 or 4.1. In all of these migrations, shorter prompts can be cached with no code change. A prompt under 512 tokens still falls below the minimum on Claude Opus 5.6.